**Q: What npm scripts does Anthropic's MCP server template for Node come with? I want to know how to run it while developing and how to build it.**

The package.json template in the mcp-builder skill's Node/TypeScript MCP guide (in Anthropic's anthropics/skills repository) defines four scripts:

```json
"scripts": {
  "start": "node dist/index.js",
  "dev": "tsx watch src/index.ts",
  "build": "tsc",
  "clean": "rm -rf dist"
}
```

During development, `dev` runs `src/index.ts` through `tsx watch`. To build, `build` invokes the TypeScript compiler, `tsc`, and `start` then runs the compiled `dist/index.js` with Node. The `clean` script deletes the `dist` folder. This template comes from the guide for v1 of `@modelcontextprotocol/sdk`, which is meant only for projects already using v1.